A release is scheduled for next week, and the product manager has asked Marcus, the team's lawyer, for a complete legal pass over everything that is shipping. Marcus wants that pass done by his own standards.

The launch-review skill in the Product Legal plugin, which is listed in the Claude marketplace, runs a full launch review against the user's framework and risk calibration. The plugin learns that calibration through its cold-start-interview skill, which connects to the launch tracker and reads past reviews.

Phrases that call for launch-review include "review this launch", "legal review for [feature]" and "can we ship this". Marcus could type "can we ship this" along with the release details. If the review finds something that needs more than a line item, Product Legal has a separate skill, feature-risk-assessment, for a deeper look at that single feature or product area.